**I'm reusing my product list from the connector analytics endpoint for `/plugins`, but `chat` and `office_agent` never show up. Is data missing?**

No, that result is expected. Among the Claude API's organization analytics endpoints, `/plugins` only ever reports three `product` values: `cowork`, `claude_code` and `chat_cowork_unified`. The last one stands for Chat and Cowork unified, which is Cowork's features inside claude.ai chat. Those three are the only surfaces with plugin attribution, so `chat` and `office_agent` do not occur there.

Your list comes from Get Connector Usage (`GET /v1/organizations/analytics/connectors`), where rows grouped by `product` can carry any of five values: `chat`, `claude_code`, `cowork`, `office_agent` or `chat_cowork_unified`. A dashboard built for `/plugins` needs only the three that have plugin attribution.